**`index.jsonl` for Claude Code raw API bodies**

`<dir>/index.jsonl` is the index that Claude Code writes when `OTEL_LOG_RAW_API_BODIES=file:<dir>` is set. It requires Claude Code v2.1.274 or later. For each response that it logs, Claude Code appends one JSON line with the fields `timestamp`, `session_id`, `query_source`, `model`, `request_id`, `message_id`, `message_uuid`, `request_file` and `response_file`. Reading it shows which request and response files belong to a transcript message.

```bash
export OTEL_LOG_RAW_API_BODIES=file:/tmp/claude-bodies
claude
cat /tmp/claude-bodies/index.jsonl
```